**Q: We're wiring our MCP client's sampling to the Gemini API, but MCP tool calls carry ids and Gemini didn't seem to have any. How is that supposed to work?**

SEP-1577 (Sampling With Tools, created 2025-09-30), the Model Context Protocol proposal that added tools to `sampling/createMessage`, addressed this mismatch. It described the Gemini API as using a `function` role, similar to OpenAI's `tool` role, and as having no tool call id concept. Gemini instead requires tool results in the exact same order as the tool use parts.

The suggested approach is for your implementation to generate the tool call ids itself, then use those ids to reorder the tool results when needed. The SEP is Final and kept as a historical record, so its notes don't cover later changes, and the current MCP specification is authoritative.